`tool_reference` expansion is the step in which the Claude API swaps a pointer such as `{"type": "tool_reference", "tool_name": "get_weather"}` for the tool's full definition before Claude sees it. The API performs this step wherever such pointers sit in the conversation history. A tool found once by the tool search tool, which loads deferred tools on demand, therefore remains callable in later turns without a second search. The developer's part is to send the assistant's content back unchanged on each next request, keeping both the `server_tool_use` block and the `tool_search_tool_result` block as they arrived.